Printing an agent's words and quitting at the right moment are the two jobs of a Python loop over a self-hosted Claude Managed Agents event stream. The words are the `block.text` values of text blocks in `agent.message` events. Quitting needs more care, because an idle session may merely be paused for a tool call, and custom tool calls or tool confirmation requests wait for your code alone:

```python
match event.type:
    case "session.status_terminated":
        break
    case "session.status_idle":
        if event.stop_reason.type != "requires_action":
            break
```

These cases sit inside `for event in stream`. The value that keeps the loop alive on an idle event is `requires_action`.